The sprint board at a restaurant-inventory startup has cards in no particular order: "flip the switch in AWS," "sign the agreement," "move customers." The team wants eligible restaurant groups' Amazon Bedrock requests to go unretained and needs a sequence.

Offering zero data retention (ZDR) to end customers on Amazon Bedrock is set up for each AWS account, in this order:

1. Request access in AWS.
2. Link the account and accept the terms in the Anthropic Verification Portal.
3. Check and mark eligible end customers, then move everyone else's traffic out of the account.
4. Opt in.
5. Check the models and set the retention mode.

Step 3 precedes step 4 because an opted-in account has ZDR on everything it sends to the models in AWS's program. Afterward, the Anthropic account team confirms that ZDR is on, and customers aren't told it applies before that.